Cognition is the company behind Devin, one of the first AI software engineers, which launched in early 2024. Its chosen focus, as CEO Scott Wu described it in a Q&A with Anthropic, is "largely the entire flow of how you work with and use a full remote agent." Wu presented this as Cognition's answer to the question of what to concentrate on above all else and make into a best-in-the-world experience.